**Q: My organization has the unified HIPAA configuration applied, and my Claude Code cloud session can't reach a package registry. What can I do as a regular developer?**

Ask an Owner to allow it. With the unified HIPAA configuration applied, an Owner has to allow any domain that a Claude Code cloud session can't reach, package registries included.

Send the Owner the domain and the environment your sessions run in. The environment matters because the procedure differs. For **Default** and other personal environments, the Owner works under **Allow network egress** at **Organization settings > Capabilities**. For an organization-shared environment, the Owner edits that environment on the **Cloud environments** page in admin settings. Either way, you start a new session afterward. In a personal environment, first select **Limited** under **Network access** and save.